`anthropic-efs-${RoleDigest}-<purpose>` is the naming pattern of the IAM roles that the Enterprise Frontier Safeguards (EFS) CloudFormation template creates for Anthropic to use on a customer-held S3 bucket. RoleDigest is a 20-character parameter that makes a stack's role names its own, and the suffix says what the role is for. Among the seven roles are `-ingest` for writing, `-read` for reading, `-maintenance` for maintenance, `-media-erasure` for erasing media, and `-verify` for "Test setup" and later checks.

```yaml
RoleName:
  Fn::Sub: "anthropic-efs-${RoleDigest}-ingest"
```